**Work in progress when a channel is removed**

Being mid-run gives a session no protection: it is deleted with the channel's other sessions, transcripts, memory, published artifacts, and scheduled tasks, which Claude Tag calls routines. A team that needs a transcript later has to export it beforehand and should expect it to identify the channel by agent ID. The operation responsible is channel removal, an irreversible action in the beta Claude Tag API for Claude Enterprise organizations only.